**Q: My validator rejects `transparency_log_leaf_index` when it's 0, since I took 0 to mean "unset." Correct?**

No, 0 is a real position. On an Access Transparency `anthropic_access` event, which records Anthropic personnel viewing your covered content, `transparency_log_leaf_index` is an integer giving the event's place in your organization's transparency log. That log is a beta feature: an append-only, signed record that you can verify independently of Anthropic's serving systems. Counting starts at zero, so 0 is the first position.

```json
"transparency_log_leaf_index": 41
```

The field is present whenever the event has a leaf in the log. An event with no leaf omits it entirely, so test for the key's absence rather than for a zero value.